**Q: Our backend already has a placeholder PIN for the session. Which PIN should the support agent use to join a Zoom cobrowse session?**

Use the one delivered by the customer SDK event `pincode_updated`. In a Zoom Cobrowse SDK session, that event supplies the PIN that agents should use.

The cobrowse get-started guide in the Zoom plugin for Claude, part of Anthropic's knowledge-work-plugins repository, labels this its "Critical PIN Rule". It warns: "Do not show or rely on provisional PIN values from backend/session placeholders." Your backend's placeholder falls under that warning, so it shouldn't be displayed or passed along.

For the user interface, the guide says to display one explicit value, labeled for example **Support PIN**, and to pass only that value to the agent flow.